**Q: I've run nightly export jobs for years, and when they die nobody hears about it. Is that why Claude for Manufacturing insists on checking how old the data is?**

Yes, that is the reason given. The access ladder in the `custom-connector` skill of Anthropic's Claude for Manufacturing plugin ranks seven ways of reaching a plant system, and Tier 7 is the scheduled export contract, such as a nightly CSV. The ladder warns that exports "stop running silently." The plugin reports data as of the last file dropped, so a stopped export leaves it working from old files. This silent failure is exactly why the ladder treats the freshness check in the plugin's `data-consolidate` skill as mandatory rather than nice-to-have.